Five dollars is written as "500" when limiting spend on a Claude Managed Agents (beta) session, because the amount is counted in cents. The limit is worth setting whenever the agent can launch background runs of many agents, since token use accumulates from each agent that a run puts to work. That limit is the session budget, and the feature that calls for it is dynamic workflows, `"workflows": {"type": "enabled"}` in the `multiagent_20261001` block. Setting `workflows` to `{"type": "disabled"}` turns the runs off. Amazon Bedrock does not offer this type.